In "Building an AI-native revenue organization" (September 15, 2026), Anthropic argues that how much a sales organization gets out of Claude depends on what the organization has built around it. The article points to two things: which systems Claude can read and write, and whether Claude has the access and controls needed to take on more complex work.